**Getting out of the admin pages and back to the regular view**

After adjusting a few seats, Jun wants to return to the view that ordinary members see. He has been opening a fresh browser tab and retyping the address each time, because nothing at the top of the screen looked like a way back.

The link is at the bottom. In the Claude for Government organization admin portal, where owners manage a single organization, the page footer contains **Switch to user view**, which leads to the user view.

The footer can hold a second link. If the person is also a tenant administrator, it additionally offers **Switch to tenant view**. Jun owns an organization but does not administer the tenant, so he sees the user view link. His colleague who holds both responsibilities finds both links in the same footer.